**Dream activity types in the Compliance API**

A Dream is an asynchronous memory-consolidation job. Three activity types in Anthropic's Compliance API feed (`GET /v1/compliance/activities`) refer to it. `platform_dream_created` records that a Dream was created, and `platform_dream_archived` records that one was archived. `platform_dream_cancelled` records that a Dream was cancelled before it completed. Each name is a valid value for the `activity_types[]` query parameter.